**Q: All my MCP tools in Python are plain `def` functions. Do I really have to switch to `async def` just to report progress?**

Yes, for any tool that sends progress updates with the MCP Python SDK. Starting the function with `async def` instead of `def` is what lets the tool send those updates while the function is still running. Progress updates are short messages that say how far along the tool is, and Claude Code needs them during the work, because each one resets its idle timeout timer.

```python
from mcp.server.mcpserver import Context

@mcp.tool()
async def install_on_tablets(version: str, ctx: Context) -> str:
```

`async def` is one of three changes. The tool also needs the `ctx: Context` parameter shown above and calls to `await ctx.report_progress(...)` as parts of the work finish.